**If I run BrowseComp with the cookbook's settings untouched, is that an exact replication of the published score?**

Not necessarily. For a strict reproduction of Claude's published BrowseComp number, look up two values in the model card for the model you are testing: the exact effort tier and the compaction trigger at which BrowseComp was reported. Effort tells Claude how hard to work, and the compaction trigger governs when server-side compaction happens. Set both to match. If you want a solid BrowseComp run and don't need a strict match, the configuration values already in the Claude Cookbook's agentic search harness for the Messages API are a good default. The tools, betas and agent loop stay the same in either case.